**`registration_pending`**

`registration_pending` is an error code returned with HTTP status 503 by Create Plugin Version, the Plugins API endpoint at `POST /v1/organizations/plugins/{plugin_id}/versions`. It means that the uploaded version was stored but is not yet usable. A later version create on the same Plugin completes it. The code appears in `error.details.error_code` of the response body. Access to the Plugins API is restricted to Claude Enterprise organizations; it is unavailable to Claude Platform (Claude Console) organizations and to organizations with HIPAA readiness enabled.